A `"redacted"` content block in Claude Managed Agents (beta header `managed-agents-2026-04-01`) signals that an advisor's delivery has its content withheld by the advisor model's policy. The advisor is the more capable model that an agent consults mid-turn, and its advice arrives in the `content` of an `agent.thread_message_received` event. Code that reads this content should test for redacted blocks before it joins the `"text"` blocks, as this Python helper does:

```python
def advice_text(content):
    if any(block.type == "redacted" for block in content):
        return "[redacted advice: content withheld by the advisor model's policy]"
    return "".join(block.text for block in content if block.type == "text")
```